The Claude API version history has three entries, each a date string used as the value of the `anthropic-version` request header. `2023-01-01` was the initial release, `2023-06-01` followed it, and `2026-10-21` is the latest. Anthropic's recommendation is to use the latest API version whenever that is possible.